**The numbers 24, 12 and 1 second in Claude Code hooks**

Twenty-four at a time per session, with sub-agents counted in the total, was the cap that Claude Code 2.1.312 introduced on October 27, 2026. On top of those 24, the release allowed up to 12 more that had waited past their event's timeout. It also began treating a `timeout` of less than 1 second as 1 second. These rules applied to two kinds of hook: prompt hooks and agent hooks.